# The baseline and what keeps it valid

Hill-climbing is the practice of improving a Claude-powered app against a fixed eval: run the eval, study failures, change something, and run again. Every later score is judged against a starting point called the baseline, so the baseline has to be measured and recorded carefully.

A baseline is a run of the app with no modifications. It covers the full eval set, and it uses whatever rep count (the number of times each prompt is repeated) was chosen for the project. The results are stored in two places: the `baseline/` directory and `_state.json`, the file that tracks the loop's state.

Scores alone do not say what produced them, so an environment fingerprint is saved with the baseline. It has five parts:

- the repo commit
- the lockfile hash
- any local patches or stubs
- disabled tools
- the model id

Before each round's run, the fingerprint is checked again. If it differs, the app is re-baselined. Whether the new score comes out higher or lower, the comparison with the old number is broken.

Sometimes a round is separated from the baseline by elapsed time or by a change in the environment. Identical code commonly drifts by a few points between measurement days. In that situation a no-change control, meaning a fresh run of the app without the candidate change, is scored alongside the candidate. The decision to keep the change is gated against the control, and the stale baseline figure is set aside.

Once the baseline exists, the eval report builder, in its full or lite form, can be run on the flow directory for an early look. With one variant on disk the full viewer offers the Evals and Transcripts tabs only. Its Summary tab stays hidden until a second variant gives it something to compare.